**Documenting the refusal screen for a help center**

A technical writer at a drone-mapping company asks the developer what staff will read when the company's screening server turns down a prompt or a file. With Inference hooks on Claude Enterprise, where your AI security server returns allow or deny (file checks are in beta), the error is assembled in order: the server's `deny_reason` for that request if it sent one, a blank line, then an appended message.

The appended part depends on **Custom blocked prompt message** in the settings:

* With custom text, users see it. The limit is 500 characters, usually a contact or the place to request an exception.
* With no text configured, a built-in default tells users to contact their administrators.
* With the message switched off, users see only the `deny_reason`.

The developer should choose one before the writer takes screenshots.